Newer developers who lack expert-level knowledge of a codebase can still architect systems and carry out modernizations with the help of agentic coding tools such as Claude Code, in Anthropic's account. The tools are described as explaining the reasoning for architectural decisions rather than only producing code, and as notably strong at teaching concepts, debugging complex issues and supporting long-form thinking about system design. These claims support the advice to treat AI like a thought partner, found in Chapter 07 of The Code Modernization Playbook.